**Q: I'm new to `rmcp`. I wrote my tools, but where does my Rust server say what it's called and that it offers tools?**

That goes in the `ServerHandler` trait. A Rust Model Context Protocol (MCP) server built on the `rmcp` crate implements `ServerHandler` to declare its name, version and capabilities, and its `get_info` method returns a `ServerConfig`. The weather server in the MCP tutorial (revision 2026-07-28) does it like this:

```rust
#[tool_handler(router = self.tool_router)]
impl ServerHandler for Weather {
    fn get_info(&self) -> ServerConfig {
        let mut info = ServerConfig::default();
        info.server_info = Implementation::new("weather", "1.0.0");
        info.capabilities = ServerCapabilities::builder().enable_tools().build();
        info
    }
}
```

`server_info` carries the name and version, and `enable_tools()` declares the tools capability. `self.tool_router` is the `ToolRouter<Weather>` field on the `Weather` struct.